Two goals pull in opposite directions when text is split up for a language model like Claude. Data efficiency, in both pretraining and inference, improves with bigger pieces, and bigger pieces are used whenever possible. Coping with an uncommon or never-before-seen word calls for smaller pieces. The pieces are tokens, the smallest units of the model, and this tension is the trade-off in token size.